A game studio's deploy tool changes three caps on its dialogue workspace in one call. The call errors, and the developer needs to know whether any caps moved.

The answer depends on the stage that failed. The Set Workspace Rate Limits endpoint in Claude Platform's Rate Limits API first validates the whole request. A single invalid entry in the `limits` array fails everything with a 400 error, and nothing changes.

Once validation passes, the entries are applied one at a time. Should one fail at that point, the request returns an error while the entries before it stay applied. If the second of three fails, the first is already stored. The tool shouldn't treat every error as a rollback; since each entry sets or clears an absolute value, it can send the same request again. The endpoint needs Admin API credentials and isn't available on Claude Platform on AWS.